The live progress pane of the Code Modernization plugin, an early-access feature in the GitHub repository anthropics/claude-plugins-official, has six kinds of buttons. **put in prompt** places the step listed under **Next** in the prompt box. **sign the brief** appears while the brief is unsigned and opens the sign-off dialog. **review rules** opens the rule review deck. **stop the run** appears while agents are working and interrupts the turn. **hide** closes the pane and **show pane** brings it back. **system 1/2** appears when the workspace holds more than one system and follows the next one.